**`/status` and the `Session kind` row**

Running `/status` inside Claude Code shows which kind of session you are in. Look at the `Session kind` row, which has three possible readings:

- `background job · attached`: a background session with a terminal attached
- `background job · unattended`: a background session with no terminal attached
- `interactive`: any other session

Background sessions are the sessions listed in agent view, a research preview feature opened with `claude agents`.